One trailing character keeps backup files out of a directory listing. Take a Claude Managed Agents memory store (public beta, text files that persist across sessions) holding `/notes/a.md` and `/notes_backup/old.md`. Scoping to `"/notes/"`, slash included, selects the first path and excludes the second:

```python
entries = client.beta.memory_stores.memories.list(store.id, path_prefix="/notes/")
```

The Python SDK argument that carries this scope is `path_prefix` on `memories.list`. Limiting how far the listing walks down the tree is a different job, handled by `depth`.